Knitters using a pattern helper ask Claude about a stitch chart. The app redraws the chart image before every request, sometimes at another size, and places it after the written pattern. Costs stay high although the pattern never changes. The owner also fears that reusing earlier processing would dull the answers.

Claude prompt caching needs exact matching. A cache hit requires 100 percent identical prompt segments, including all text and images up to and including the block marked with `cache_control`. A redrawn chart inside that span spoils the match, and so does an edited word. Render the image once, store it, and send the same image and text on every call.

The worry about quality is unfounded. Caching has no effect on output token generation, and the response is identical to what Claude would return if prompt caching were not used.